Swapping only the model name in an existing integration can lower the level at which requests run. Picture a code-review bot that never specified effort: on Claude Sonnet 5.5 it ran at `high`, and after moving to Claude Sonnet 5.6 it runs at `medium`. The cause is the default effort level, which differs between the two models in the Claude API. Teams have good reason to make the move, since Claude Sonnet 5.6 gives well-scoped coding, agent, and enterprise work the best mix of intelligence and speed.